**Q: With the customer-escalation skill in Anthropic's customer-support plugin, an escalation always ends up with engineering, doesn't it?**

It doesn't. The skill tells Claude to identify the right target among five: L2 Support, Engineering, Product, Security, or Leadership. L2 Support is the second support tier, made up of senior support or technical support specialists.

The skill's escalation tiers guide the choice. A confirmed bug or infrastructure issue goes from L2 to Engineering, while a feature gap or a needed design decision goes from L2 to Product. Any support tier can escalate to Security for matters such as potential data exposure or unauthorized access. Determining the target is the fourth step of the skill's workflow, after business impact has been assessed.